# Design note: permission policies, platforms and data retention

This note records what a team should know before building on permission policies in Claude Managed Agents.

**Scope.** Permission policies decide which tool calls can run. They span the agent toolset, MCP toolsets and custom tools.

**Status and platforms.** Managed Agents is in beta, with the beta header `managed-agents-2026-04-01`. Permission policies are available, also in beta, on four platforms:

- Claude API
- Amazon Bedrock
- Claude Platform on AWS
- Claude Models on Google Cloud (Anthropic managed)

**Defaults across platforms.** The API defaults are `always_allow` (calls run without a check) for the agent toolset and custom tools, and `always_ask` (each call waits for approval) for MCP toolsets. Amazon Bedrock gives `auto`, in which the server decides, to an agent toolset or MCP toolset sent with no policy, and falls back to `always_ask` where `auto` isn't available. A design that targets Bedrock alongside another platform can state its policies explicitly so that it doesn't depend on either set of defaults.

**Custom tools.** These execute in the application. The component that runs them needs a step that checks each call's permission outcome first, and that step belongs in the design from the start.

**Data retention.** Managed Agents is not eligible for zero data retention (ZDR). The one exception is self-hosted Managed Agents under Legacy ZDR. Sessions are stateful resources, and their transcripts persist until you delete them.